If a repository-scanning step needs a hand-written system prompt and a model different from the session agent's, a workflow-defined agent won't deliver that in Claude Managed Agents (beta). Agents that a dynamic workflow defines receive whatever system prompt the workflow gives them and share the session agent's model. An agent that keeps the configuration it was created with, the way a roster agent keeps it under delegation from a coordinator, is one that has been listed in `workflows.predefined_agents`. Threads in a run can use either kind.